**Q: Can I just run `fetch-sample.sh` from inside my clone of life-sciences? Seems simplest.**

Don't run it there. The Binder Gauntlet script writes `target/` and `controls/` into whichever directory you run it from, so the sample README in Anthropic's life-sciences repository says to use an empty working folder outside the repository. That way the fetched files never end up in a commit:

```bash
mkdir ~/binder-run && cd ~/binder-run
sh <path-to-this-repository>/binder-gauntlet/sample/fetch-sample.sh
```

Read the script before you run it; it is about forty lines. It downloads only from `files.rcsb.org` and `rest.uniprot.org`, and it fills the two folders with everything for the PD-L1 sample except the multiple-sequence alignment, which you build yourself if a predictor needs it.